A board-game rules assistant offers a model dropdown filled with Opus and Sonnet versions. Before letting the SDK execute rulebook lookups automatically, its developer wants to check every dropdown entry for compatibility.

The feature in question is the tool runner, a beta part of Anthropic's SDKs that runs tools when Claude calls them. These Opus models are supported:

- `claude-opus-5-6`
- `claude-opus-5-5`
- `claude-opus-5`
- `claude-opus-4-8`
- `claude-opus-4-7`
- `claude-opus-4-6`
- `claude-opus-4-5-20251101`

Four Sonnet models are supported as well:

- `claude-sonnet-5-6`
- `claude-sonnet-5-5`
- `claude-sonnet-5`
- `claude-sonnet-4-6`

The selected ID is passed as the `model` parameter, for instance `model="claude-sonnet-5-6"` in the Python call `client.beta.messages.tool_runner(...)`. The developer should compare IDs character by character, noting that `claude-opus-4-5-20251101` is the only one in these two lists with a date suffix.